**I'm writing retry logic around Code Artifact deletion in the Claude Compliance API. I assumed a second DELETE on the same Artifact would just return 200 again. Will it?**

No. Repeating `DELETE /v1/compliance/apps/code/artifacts/{artifact_id}` on a Code Artifact that was already deleted returns 404. If your first request succeeded and your retry fires anyway, expect 404 on the retry.

Be careful about reading every 404 as "already deleted", because the same status comes back for an Artifact that doesn't exist or that belongs to another parent organization. Also handle 403 with error code `deletion_not_allowed`, which replaces the 404 when the server cannot delete in every organization that the key reaches.